A token that Claude Code already holds may stay usable until expiry after a developer leaves, if they used a gateway, an Amazon Bedrock proxy, or in-app Workforce Identity or Entra ID sign-in. Besides removing provider or gateway access, the Enterprise Admin Console administrator acts where the developer authenticates. Sessions are revoked at the identity provider for in-app Workforce Identity sign-in and for a gateway or Bedrock proxy reached through an identity provider. They are revoked in Microsoft Entra ID for in-app Entra ID sign-in. In-app Google sign-in calls for removing the Google account's project access.